# Review comments on a Claude Code rollout plan

These comments respond to two items in a teammate's draft plan for adopting Claude Code.

**Draft item 1:** "Reserve time for Claude Code to index each repository into its vector database."

Please remove this item, because the step it describes does not exist. Claude Code does not index an entire codebase, and it uses no vector database (a store built for similarity lookups) to hold information about the code. It searches and reads files at the moment it needs context. Anthropic finds this more effective and flexible than full codebase indexing, since Claude Code is good at sifting through a codebase and gathering what it needs on the fly.

**Draft item 2:** "Run Claude Code in GitHub Actions through a reusable workflow shared by all repositories."

A reusable workflow is one that other GitHub Actions workflows call. The plan should mention one known failure here: the error "Workflow validation failed" typically occurs with reusable workflows. I suggest adding this short runbook so that whoever hits the message knows what to do:

1. Verify that the workflow syntax is correct.
2. Verify that all required parameters are passed.
3. If both checks pass and the error remains, file an issue at github.com/anthropics/claude-code-action and include the workflow configuration.

**Requested changes:** delete the indexing item, and attach the three-step runbook for "Workflow validation failed" to the GitHub Actions item.